**A temporary home for each test run**

When a Claude Code plugin is tested, the agent handling a case doesn't work from your real home directory or your everyday configuration. It starts as a `claude -p` child process that has the plugin loaded, and its home directory, working directory, and Claude Code configuration are all temporary ones provided for that run. This is how `claude plugin eval`, found in Claude Code v2.1.269 and later, isolates its runs.